**Your own server certificate: an option with no setup run**

"Your own server certificate" is one of the certificate options for an MCP tunnel in Claude Enterprise. Under this option, setup doesn't run, whether you are following the steps to run setup again or those to run it with a new token. Deployments made with `kubectl apply` are required to use this option, so setup doesn't run for them.